**Q: Newbie here. Travelers will send my bot pictures of signs and chat in their own languages, and it has to call a lookup function. Does that narrow down which Claude model I can use?**

Those needs don't rule out any current model. Claude Fable 5.2, Claude Opus 5.6, Claude Sonnet 5.6 and Claude Haiku 5.5, the current models in Anthropic's Claude family of large language models, all accept both text and images as input. All four also have multilingual capabilities and support tool use, which covers your lookup function.

Output is text, so the bot can read a photographed sign and answer in words. With these capabilities shared, choose among the models on price, speed and how demanding the task is.